To trace which instrument, analyst and time lie behind a flattened row, read its metadata columns back to ASM JSON fields. The `instrument_serial_number` column comes from `device-system-document.device-identifier`, and `instrument_model` comes from `device-system-document.model-number`. The `measurement_datetime` column holds `measurement-time`, and `analyst` holds the identically named field, both taken from the `measurement-aggregate-document`. In the cell-counting example, serial `VCB001` and model `Vi-CELL BLU` arrive this way. The mapping is defined in the flattening guide of the instrument-data-to-allotrope skill, part of Anthropic's Bio-Research plugin.